**How OAuth sign-in crosses an MCP tunnel in Claude Enterprise**

An MCP server reached through an MCP tunnel often relies on an OAuth authorization server, the organization's identity provider. When only the organization's own network can reach that authorization server, members can't sign in from Claude. The remedy is to carry Claude's calls to the authorization server through the tunnel as well. None of this work is needed when the authorization server is public, publishes public endpoint URLs, and has no source-IP allowlist that blocks Anthropic.

Two different callers take part in a sign-in. The member's browser calls the authorization endpoint, so that endpoint has to be public or sit on a corporate network that the device is on. Claude calls the metadata, the token endpoint, and any dynamic client registration endpoint, and each of these has to be public or on a tunnel hostname. The browser's endpoint can't move to a tunnel hostname, because such a hostname accepts connections only from Claude.

Claude learns the endpoint URLs by default from two documents: the authorization server's metadata and the MCP server's `/.well-known/oauth-protected-resource`. A private authorization server usually lists internal hostnames, and sign-in then fails. A public one fails too if its source-IP allowlist blocks Anthropic's outbound IP addresses. Two methods fix either case: Tunnel OAuth configuration, a connector setting that holds the URLs, and split metadata, in which the documents list one hostname for browsers and a tunnel hostname for Claude.

Each method depends on a tunnel route to the authorization server. The route's name and the tunnel domain from the tunnel's page in claude.ai combine into the hostname: a route named `auth` gives a URL such as `https://auth.abc123.tunnel.anthropic.com`. That URL carries no port, and the route needs no connector. Once the route exists, you complete one of the two methods, not both.